Each finished job on Sofia's documentation site must leave a changelog entry behind. Claude Code sometimes closes a task without one, and she notices only at publishing time.

A `TaskCompleted` command hook, a shell script that Claude Code runs when a task is being marked as completed, can hold the task back with its exit code. When the hook exits with code 2, the task is not marked as completed, and whatever the script wrote to stderr is fed back to the model as feedback. Sofia's script checks that the task title appears in the changelog:

```bash
#!/bin/bash
INPUT=$(cat)
TASK_SUBJECT=$(echo "$INPUT" | jq -r '.task_subject')

if ! grep -qF "$TASK_SUBJECT" CHANGELOG.md; then
  echo "Add a CHANGELOG.md entry for: $TASK_SUBJECT" >&2
  exit 2
fi

exit 0
```

The `>&2` redirect matters, since stderr is the text that reaches the model.